**One of our marketplaces in Claude Enterprise mirrors a Git repo. I figured I could retire a plugin there with the Plugins API delete and leave the repo alone. Correct?**

No. For a plugin in a marketplace synchronized from Git, `DELETE /v1/organizations/plugins/{plugin_id}` returns `400`. You have two ways to get rid of such a plugin: take it out of the repository, or remove the whole marketplace in claude.ai.

The delete endpoint is for plugins in `manual` marketplaces. There it works on any plugin, whether the organization or a member owns it, given an Enterprise Admin API key with the `write:plugins` scope. The marketplace type decides whether the call works, so check where the plugin lives first. A successful delete is permanent.